**MCP Tunnels in the C# Bedrock package: since which version? And did dreaming come at the same time?**

Both arrived together in version 0.11.0 of the Anthropic C# SDK's Anthropic.Bedrock package, released on 2026-07-16. That release listed two API features: support for dreaming and support for MCP Tunnels (MCP is the Model Context Protocol). The release just before it was 0.10.0, dated 2026-06-09, so a project pinned to 0.10.0 or older has neither feature in the package. Whichever of the two you are after, the version to require is the same: Anthropic.Bedrock 0.11.0 or later.